**QuickNode plugin for Claude**

QuickNode is a plugin listed in the Claude marketplace on claude.com. Its tagline reads "Manage blockchain infrastructure right in Claude." According to the listing, the plugin brings enterprise blockchain infrastructure management into Claude through a single connector. That one connector supplies a set of named tools for working with endpoints, security, rate limits, logs, usage and billing. The marketplace page offers an "Add to Claude" button for it.